Filter by Zapier is the step that the build-connector skill's Zapier reference, in Anthropic's Small Business plugin, calls the single biggest lever on a Zap's monthly bill. A Zap is a standing automation that runs on Zapier's side without Claude. In one, every action step that runs on every record that gets through is a task, so steps are counted per event. The reference says to place the filter immediately after the trigger, before any action that costs a task, on the narrowest condition the scope defines, because filtered-out runs are cheaper than full runs.